Omar, a technical writer, added a server to Claude Code under the name `docs`. Its maintainer says it includes something called `pdf` for working on PDF files, and Omar needs the exact command to run it on his quarterly report.

The `pdf` item is an MCP skill, meaning a skill that an MCP server provides alongside its tools. In Claude Code, an MCP skill's name is `<server>:<skill>`, so this one is `docs:pdf`. Omar types that name as a command, followed by the file:

```text
/docs:pdf report.pdf
```

This runs the skill on `report.pdf`. The plain `docs:pdf` form applies because Omar added the server himself; connector and plugin servers add a prefix to the name. MCP skills require Claude Code v2.1.331 or later, or v2.1.347 or later for skills from claude.ai connectors.